Wen manages IT for a university department. He waved through the search action of the library plugin's connection, named `search`, believing that he had approved the library's web address. His marketplaces hold dozens of plugins from other authors.

He approved more than he intended. In Claude Desktop on 3P, an `"allow"` tool permission for a plugin's remote MCP (Model Context Protocol) server is matched on the server's name, not on its address. It covers a server of that name in every plugin from the organization's marketplaces, so another plugin's `search` server pointing at a different host is covered too.

To limit the addresses that plugin servers can use, Wen sets `allowedPluginMcpServers`. An entry with no path covers the whole host, so on a gateway shared by many servers he enters each server's whole address.